A backend engineer has a service that returns very long replies, tens of thousands of characters each, and she dreads writing code to chop them up before an AI model can read them. Stairwell, a cybersecurity company, had API responses of that size and pasted them straight into Claude. Ben Smith, VP of Engineering at Stairwell, credited the context window, the amount of text a model can take in at once. "The context window is so much larger," he said in Anthropic's case study. He put the responses at "probably 30-40,000 characters" and said the team could "just paste it into Claude." The case study says the large window lets Stairwell analyze more data at once.